A finance analyst in Sydney is lining up Claude API spending against her calendar and wants to know when each reported day begins and ends. Her figures come from the legacy Get Cost Report endpoint, `GET /v1/organizations/cost_report`. Its `data` array holds time buckets, and each bucket has `starting_at`, `ending_at` and a `results` array of cost items.

```json
{
  "ending_at": "2025-08-02T00:00:00Z",
  "results": [],
  "starting_at": "2025-08-01T00:00:00Z"
}
```

The start is inclusive and the end is exclusive, so this daily bucket runs from midnight to midnight UTC. It covers August 1 in UTC, which is not her local day, and the instant `2025-08-02T00:00:00Z` falls outside it. Days with no costs still appear, with an empty `results` list. For new integrations, `GET /v1/organizations/analytics/cost` in the Usage and Cost Analytics API is the endpoint to use.